Google Cloud (Anthropic managed) lets Claude Code reach the Anthropic-operated Claude API through your Google Cloud project when you set `CLAUDE_CODE_USE_ANTHROPIC_GOOGLE_CLOUD`. Missing on this provider are all features that require a Claude subscription, plus Channels, GitHub Actions, the analytics dashboard, server-managed settings, and the `/design-sync` and `/import` commands. Fast mode is supported on Opus 5.5 and later and on Fable 5.2. Unlike Google Cloud (Google managed), it offers the Advisor in Claude Code v2.1.300 or later, though the Advisor is deprecated and turns off starting in January 2027.